**Q: If I pin an older API version, will newer Claude models take a prefill again?**

A: No. Prefill support in the Claude Messages API follows the model, and the API version has no effect on it. A prefill is an `assistant` message that you write and place last in `messages` for Claude to continue.

Claude 4.5 and earlier models accept one, provided that the model isn't retired on the platform you're calling. A retired model fails every request, with or without a prefill. Every other model answers a prefill with a 400 error.

For those other models, end `messages` with a `user` message and use an alternative: structured outputs for JSON that follows a schema, or system prompt instructions for another format or a reply without a preamble.